`memory` is the name of Claude's memory tool, which keeps files under `/memories` so that Claude can carry information from one conversation to the next. Its data handling status on Claude Platform covers calls to `/v1/messages`, the Messages API endpoint, that include this tool. Such calls are HIPAA eligible. They are also eligible for zero data retention (ZDR), although restrictions apply to ZDR when the request uses one of the Covered Models.